**Redirect port and Redirect host in Claude Code's terminal redirect URI**

**Redirect port** and **Redirect host** shape the redirect URI that an admin registers at the identity provider for Claude Code in the terminal, when the organization manages Claude Code from the Enterprise Admin Console. With a provider that also matches the port, such as Okta, the URI includes the port:

```
http://127.0.0.1:53180/gateway-sign-in/callback
```

The organization's own **Redirect port** goes in place of `53180`. When **Redirect host** is `localhost`, the URI has `localhost` where `127.0.0.1` would be.